Turning a problem statement or a feature idea into a structured product requirements document (PRD) is one of the tasks handled by the Product Management plugin in the Claude marketplace on claude.com. User stories, requirements prioritization, and success metrics are all part of the generated document, the plugin's listing says. The command that produces these PRDs is `/write-spec`.